A developer building a macOS app on the Zoom Meeting SDK has four jobs to place: UI integration, join/start state, SDK access, and signing and tokens. One layer model gives each job its own home. AppKit/Swift UI integration belongs to the app shell, and the join/start state machine is the meeting coordinator. The `ZoomSDK` class and service delegates make up the SDK service/controller layer, while signing and tokens go to a backend service. That model comes from the "macOS Architecture" page of the Meeting SDK skill in the partner-built Zoom plugin for Claude, found in anthropics/knowledge-work-plugins.